A new organization, not the existing one, is the right home for a certain beta when a company combines Legacy Zero Data Retention with a Business Associate Agreement (BAA) with Anthropic. Declaring the present organization free of protected health information (PHI) is not the way in, whether the declaration would go through the account team or the Verification Portal. The beta in question is Enterprise Frontier Safeguards (EFS), for Claude's most capable models.